Teachers add reading material to a lesson planning app in several ways: some upload PDFs, some paste links to PDFs, and others type plain text. The C# developer has started writing a converter that flattens everything into one string before passing it to Claude.

Document input on the Claude API handles several forms through one block type. In the C# SDK, `DocumentBlockParam` has a `Source` property that takes the `DocumentBlockParamSource` union. Its five variants are `Base64PdfSource`, `UrlPdfSource`, `PlainTextSource`, `ContentBlockSource` and `FileDocumentSource`.

Her three cases map onto three of them: `Base64PdfSource` for PDF bytes encoded as base64, `UrlPdfSource` for a linked PDF, and `PlainTextSource` for typed text. An uploaded PDF, for example, becomes this block:

```csharp
new DocumentBlockParam { Source = new Base64PdfSource { Data = base64String } }
```